**`planModeInstructions` (TypeScript Agent SDK)**

`planModeInstructions` is a string option of `query()` in the TypeScript Agent SDK, `undefined` by default, that holds custom workflow instructions for plan mode. When `permissionMode` is `'plan'`, the string takes the place of the default plan-mode workflow body. It replaces only that body. The CLI continues to add its plan-mode preamble, along with a footer telling Claude how to hand over the plan.

```typescript
const options = {
  permissionMode: "plan",
  planModeInstructions: "List the files to change, then the steps in order.",
};
```